Trend analysis in the portfolio-monitoring skill, part of Anthropic's anthropics/financial-services repository, applies when multiple periods of financials are provided. In that case the skill has Claude chart key metrics over time, namely revenue, EBITDA and cash. Claude is also told to identify trends as accelerating, decelerating or stable, and to compare the portfolio company's performance against the underwriting case.